The copy-edit pass is one of the report-writing steps governed by the style guide of Clinical Trial Forecast, a skill in Anthropic's anthropics/life-sciences repository. The guide allows this pass to lengthen a part of the report by up to 10%. The allowance has a condition: it applies when the added length is what splitting sentences costs.